An IT administrator at a game studio has a contract on his desk and wants the cost figures his developers see in Claude Code to reflect it. He also looks after a second organization that needs reported figures to sit above list price by a fixed proportion.

Both cases fit Claude Code's `modelPricing` managed setting (v2.1.242 or later), which accepts contract terms in one field or in both:

- `overrides` holds the per-million-token rates for each model.
- `multiplier` is a value below 1 for a flat discount, or above 1 for a markup.

For the studio, whose contract lists a rate per model, he fills in `overrides`. For the second organization he uses a `multiplier` above 1, and a markup like that needs Claude Code v2.1.271 or later. Either way, the setting changes what Claude Code reports, and Anthropic's charges are unaffected.